"Keep this tool, but let me approve its calls" and "this agent should not have that tool at all" are different requests in Claude Managed Agents (beta), and each has its own mechanism. The first concerns when an enabled tool runs, which is the job of a permission policy, in this case `always_ask`. The second concerns whether the tool is part of the agent, and the way to remove it entirely is to disable it.